**`--scope` and `VAULT_ID` in the Azure CLI grant for Claude CMEK**

`--scope "${VAULT_ID}/keys/<your-key-name>"` points the role assignment at one key rather than at the vault. It appears in the final Azure CLI step of creating an Azure Key Vault key for Claude's customer-managed encryption keys (CMEK). That step gives Anthropic's service principal the "Key Vault Crypto Service Encryption User" role, and `az keyvault show` supplies `VAULT_ID`.

```bash
VAULT_ID=$(az keyvault show --name <your-vault-name> --query id -o tsv)

az role assignment create \
  --role "Key Vault Crypto Service Encryption User" \
  --assignee-object-id <sp-object-id> \
  --assignee-principal-type ServicePrincipal \
  --scope "${VAULT_ID}/keys/<your-key-name>"
```

`<sp-object-id>` is the service principal's `id`.